**Claude Approvals on draft pull requests**

Claude Approvals, the GitHub pull request check that reports who still has to approve, posts no check while a pull request is a draft. The fix is to mark the pull request ready for review. Draft status is one of the causes of a missing check that an author can verify alone, without help from an Owner or Claude Ship admin of the Claude organization.